A print shop's in-house developer wants his Model Context Protocol (MCP) server to ask staff for one paper size. The values already read well, so separate labels would add nothing.

That case matches `UntitledSingleSelectEnumSchema` in the meta-schema proposed by MCP SEP-1330 (created 2025-08-11): one choice, plain values. The definition requires two properties. `type` must be the constant `"string"`, and `enum` must be an array of strings with at least one item. String `title` and `description` properties are optional.

```json
{
  "type": "string",
  "title": "Paper size",
  "description": "Choose one size",
  "enum": ["A4", "A5", "Letter"]
}
```

The definition sets `additionalProperties: false`, so an extra key of his own invention would not match it, and neither would an empty `enum`. SEP-1330 is a Final, historical record of the accepted design, and the current MCP specification holds the authoritative requirements.